**Q: My Claude project instructions have grown into a long list covering every task I might ever ask for. More detail is better, right?**

Trim them. Claude performs best when project instructions are concise and stick to three things: general context about the project, key guidelines, and Claude's role. Directions for a specific task belong in the chat where you ask for it.

For a newsletter project, the instructions might describe the audience, the house style, and Claude's role as editor. A request to cut this week's introduction to two paragraphs goes in the chat. Shorter instructions also leave more room in the context window, the amount of information Claude can work with in one chat, and help with your usage limits.